**Registering a new customer before making requests for them**

Priya builds a tutoring app on the Claude API. Every student's question goes out from her backend, and she wants a way to register each student and get back an identifier she can attach to that student's requests.

The Claude API's Create User Profile endpoint does this. A call to `POST /v1/user_profiles` registers one of a platform's end customers and returns the ID to send on the requests the platform makes for that customer. Priya calls it for a student and stores the returned `id`, which begins with `uprof_`.

```http
POST /v1/user_profiles

{
  "access_type": "application",
  "name": "Dana Whitfield"
}
```

The endpoint accepts two optional headers, `anthropic-version` and `anthropic-workspace-id`. The body parameters `access_type`, `external_user_details`, `metadata` and `name` are all optional as well.